The night before a hands-on workshop, a teaching assistant upgrades scvi-tools on the demo laptop with `pip install --upgrade scvi-tools`. Afterwards the package misbehaves, and running the upgrade again changes nothing. She needs a way to start over with that package.

When an upgrade leads to issues, the scvi-tools environment setup reference in the bio-research plugin (GitHub repository anthropics/knowledge-work-plugins) recommends a clean install. It has three steps, run in this order:

```bash
pip uninstall scvi-tools
pip cache purge
pip install scvi-tools
```

The first command removes the installed package, the second empties pip's cache, and the third installs scvi-tools again. The reference presents this sequence as the fallback for trouble, after the ordinary upgrade commands.